`page` is the optional pagination parameter of the beta Claude Tag List Slack Channels endpoint, `GET /v1/organizations/claude_tag/slack_channels`, in the Claude API. It takes an opaque cursor string copied from the `next_page` field of a previous response. A cursor resumes only a request that uses the same `include_inherited` value, the boolean that chooses between resolved and stored channel settings. The endpoint ignores `page` when `slack_channel_id` is present.